According to the inventory-planner skill in Anthropic's Small Business plugin, a vendor email should be short. Its useful content is what is being ordered or a reference to the attached purchase order; when the owner needs it by, and why if the timing is tight; any question about availability, a substitution or a price check; and how the owner wants confirmation. The skill tells Claude to avoid apologizing for ordering, over-explaining, and any pleasantry the owner would not actually write.